**Q: State-registered advisers and pure broker-dealers: which rules does the Claude for Financial Advisors compliance checklist apply to them?**

Anthropic's plugin checklist, dated to the rules as of July 2026, treats the two differently. A state-registered adviser is subject to Section 206, and the state's own advertising rule governs its advertising. The checks drawn from the SEC's Marketing Rule, Rule 206(4)-1, therefore run only as a proxy for such a firm, and the CCO (chief compliance officer) should check the state's rule.

For a firm that is a broker-dealer only, the governing rules are FINRA 2210 and Reg BI. Neither the Marketing Rule's checks nor Section 206 apply to it, according to the checklist.